A food delivery company's data pipeline has a quality check that flags transcripts as incomplete. Its developer sees `<system-note></system-note>` in cloud sessions and wants to count each empty pair as one hidden passage, then search the JSON for a field confirming it.

Neither step works with the Compliance API's remote session transcripts, which Claude Enterprise organizations can retrieve. The transcript may drop part or all of the text between tags that Anthropic added for Claude, such as `<system-note>` (a note for Claude). The tags are kept, which explains the empty pair, and no field signals the omission. The reverse inference also fails: an empty pair is no proof that anything was removed, and a person can type the tags. A pair with text inside may be partial too. Store the message as returned and drop the hidden-passage metric.